**Clearing a database connection that holds up an upgrade**

At a property-management firm, a colleague left a database transaction open and went home. The upgrade of the firm's maintenance-dispatch agents on Kubernetes is now stalled behind it, and the team accepts losing that transaction's uncommitted work.

In self-hosted Claude Managed Agents, a blocked migration (the schema change that runs before servers start) repeats `a migration still waits for {lock}` or `the database ended a migration's wait for {lock}` in its log. To end the blocking transaction, which discards its uncommitted work, the developer runs:

```sql
SELECT pg_terminate_backend(<pid>);
```

The `pid` comes from the log line. When the line doesn't include one, she finds the waiting migration's row in `pg_stat_activity` and gets the blocker from `pg_blocking_pids(pid)` on that row. After the migration's Job has finished or failed, she runs `helm upgrade` again.